**We have an annoying bug where a modal gets cut off, but only when the window is narrow. Is there any way for Claude Code to see that for itself?**

Yes, with computer use, which lets Claude view your screen and control approved apps from the Claude Code CLI on macOS. It's off until you enable `computer-use` in `/mcp`. For a visual bug that appears only at certain window sizes, ask Claude to find the size that triggers it:

```text
The settings modal clips its footer on narrow windows. Resize the app
window down until you can reproduce it, screenshot the clipped state,
then check the CSS for the modal container.
```

Claude then resizes the window, captures a screenshot of the broken state, and reads the stylesheets involved.